On verification, the deploy-rollout triage reference in Anthropic's On-Call Kit says: "Verify the fix with the same tools that found the bug." Its reasoning is that a different tool verifying is a different claim. In the file's fictional webhook incident, a new access grant was not confirmed with a unit test of the grant. A real deploy was triggered from the true entry point and observed end-to-end into the channel that announces deploys.